Felix, a build engineer, runs Claude Code in `bypassPermissions` mode and expects no interruptions. Since he restricted Claude's reads to his project, he sometimes gets a permission prompt anyway, even for commands that mention only folders inside the project.

The prompts come from `permissions.blockReadsOutsideWorkingDirectories` (Claude Code v2.1.257 or later), the setting that keeps Claude's file tools from reading outside the working directories. While it is on, a Bash command that the shell parser can't trace triggers a permission prompt, even in `bypassPermissions` mode. A command that changes directory more than once is an example, and so is one that runs a subshell. Naming only paths inside the working directories doesn't exempt such a command.

There is one way around this prompt that keeps the block: it doesn't apply when the command runs in the sandbox and the sandbox enforces the block.